A developer who keeps data in a Pinecone vector database and wants Claude to answer questions from it can use retrieval-augmented generation, usually shortened to RAG. Semantic search finds the stored entries closest in meaning to the question, and Claude answers using what was found. Anthropic's Claude Cookbook has a worked Python example of this connection between Claude and Pinecone. Alex Albert wrote it, it appeared on February 18, 2024, and its title is "Retrieval-augmented generation using Pinecone".